**HubSpot returning 0 tickets in review-reputation**

The review-reputation skill in Anthropic's Small Business plugin tells Claude not to treat a result of 0 tickets from HubSpot as an error. Test portals and new accounts legitimately have 0 tickets, the skill notes, so surfacing a warning creates noise and erodes trust. Its example of what to avoid is the message "HubSpot returned 0 tickets. Check your connection or permissions."